A contractor keeps four editor windows open, runs unattended scripts on the same laptop, and leaves a hosted session working while she is away. She wonders whether every window checks her plan usage separately, and what happens to a pending approval if the hosted container restarts. Claude Code 2.1.275 changed both. Editor windows and non-interactive sessions on one machine now share a plan-usage read made in the last minute, instead of each calling the usage endpoint. For hosted sessions, an unanswered permission prompt now stays up after a container restart, instead of the session asking again. When she returns, the prompt she had not answered is still there to respond to.